A data platform engineer must rerun last month's claims screen and get the same answer. She worries that live lookups to outside services could need logins mid-run or return different data than before.

The fraud-detection skill in Anthropic's anthropics/healthcare repository avoids live lookups in its deterministic pipeline. Enrichment, the supporting data about diagnosis codes, coverage policy and providers, is read from local cached files. `scripts/fetch-enrichment.js` fetches them into `$CLAUDE_HEALTHCARE_DATA/fraud-detection/data-cache/enrichment/`, and `scripts/enrichment.js` loads them. The skill gives the result as "no runtime auth, no drift, fully reproducible."

```bash
node "${CLAUDE_PLUGIN_ROOT}/skills/fraud-detection/scripts/fetch-enrichment.js"
```

The healthcare plugin also bundles MCP servers for CMS Coverage, ICD-10 and the NPI Registry. Those are only for interactive exploration during the adjudicate and synthesize stages, and the pipeline does not depend on them.